A single queue consumer drafts replies for every shop on a craft-marketplace messaging tool, using one set of credentials. Now shops eligible for zero data retention (ZDR) and ineligible shops must go through separate Claude workspaces. Since this workload serves both groups, it chooses each request's workspace from the company's eligibility results.

How it reaches a workspace varies by platform. On the Claude API, the workload needs a credential for each workspace that it uses, such as a service account's federated token, so the consumer holds two. On Claude Platform on AWS and Claude Models on Google Cloud (Anthropic managed), each request names its workspace instead. Before switching, the developer should check which resources are scoped to a workspace, because a workload that changes workspaces can't reach some resources from its old one.